**The default thinking block, field by field**

A default thinking block in a Claude Messages API response has the type `thinking`, an empty `thinking` string and a filled `signature`, the encrypted copy of Claude's full reasoning. The string is empty because thinking text is hidden by default. A `text` block with the answer follows, as in this response from `claude-opus-5-6`:

```json
{
  "content": [
    {
      "type": "thinking",
      "thinking": "",
      "signature": "EosnCkYICxIMMb3LzNrMu..."
    },
    {
      "type": "text",
      "text": "**Apply the 25% discount first, then the $15 coupon.** You'll pay **$81.00**. ..."
    }
  ]
}
```